Each time a new task arrives, a product built on the Claude API needs something created for it, a stream of events to follow, logic that responds to tool calls, and a way to bring the result into the product. All of this is dynamic, so it lives in application code and goes through an Anthropic SDK. The resource being driven is the session, started per task with `sessions.create()`.